**Extra plugins for the sales team, on top of the company set**

A sales operations manager has a collection of plugins that only her team needs, but her people should also keep everything the rest of the company gets in Claude Desktop 3P, including whatever IT adds next quarter.

A permission policy in the Enterprise Admin Console, meaning settings for one group, can give that group its own plugin marketplaces, either in addition to the organization-wide list or instead of it. The administrator opens the sales group's policy and clicks **Edit** next to **Plugin marketplaces**. A newly created list is empty, and the **Also include the organization’s marketplaces** checkbox starts selected.

He leaves it selected and adds the sales marketplace. The group then gets the marketplaces in the policy and those in the organization-wide list. When a marketplace is added to the organization-wide list later, the sales group gets that one too.